# Monitoring spec: what to log from Compliance API responses

This spec covers a standalone Claude Console organization that calls `/v1/compliance/*` with several Admin API keys. Having no parent organization, it holds the budget of 600 requests per minute itself, and all of its keys spend from that budget. Chart usage for the whole organization, not for each key.

**On every authenticated response**, record these headers:

| Header | Meaning |
| --- | --- |
| `anthropic-ratelimit-requests-limit` | Requests allowed per minute |
| `anthropic-ratelimit-requests-remaining` | Requests still available in this window |
| `anthropic-ratelimit-requests-reset` | RFC 3339 time when the full budget comes back |

Workers should slow down as the remaining count falls. Tag each sample with its endpoint, because Security posture and the remote session list with `order_by=updated_at` can report their own limit in these headers.

**On every 429**, also record `retry-after`, `error.type`, the message and `request-id`. Exceeding the shared limit yields `rate_limit_error` with the text "Compliance API rate limit of 600 requests per minute per parent organization has been exceeded", typically alongside values such as `retry-after: 25` and a remaining count of `0`. The message asks for the `request-id` value when you contact Anthropic support.

**Do not label every 429 as shared-limit exhaustion.** The Compliance API has other limits: a second budget on the remote (cloud) session endpoints, the lower `order_by=updated_at` limit, the lower Security posture limit, and a separate delete budget that project or file deletes in the new projects experience can use up. A 429 from the second remote session budget always carries `retry-after: 1`, a minimum wait, so back off exponentially if it repeats. Count "Server busy reading large transcripts" separately. Only the local session messages endpoint returns it, on very large sessions, and it is not a limit on the organization.